**Reading analytics dashboards with Claude in Chrome**

Claude in Chrome is a browser extension available to all paid plan users. One of its uses is collecting product metrics. A person names the numbers they want, and Claude navigates web analytics dashboards such as Amplitude, Mixpanel or other tools, extracts those numbers, and compiles them into a summary that can be pasted into a team update or Slack. The person exports nothing, switches no tabs and copies nothing by hand.

The mechanism is browser use: Claude works through the browser sessions the user already has. If the user is logged into Amplitude and Mixpanel, Claude can reach the same dashboards and reports that the user sees. No API keys are needed, and there is no integration to configure.

That design carries one requirement. Because Claude travels on the user's own sessions, the user has to log into each analytics tool in Chrome before starting.

The result is a single summary even when the numbers come from several tools. A typical one has a section per source. A "User Growth" section marked as coming from Amplitude might list weekly active users (WAU) for four weeks with week-over-week changes, such as 26,455 rising to 27,102 (+2.4%). A "Feature Engagement" section marked as coming from Mixpanel might report new dashboard adoption at 34% of WAU, up from 28% the week before. A short written recap at the end condenses both sections into a few sentences for the team update.